**I set `anthropic-user-profile-id` on my Claude API calls. Doesn't that alone make the customer pay?**

It doesn't. In Linked billing (beta), the header and the body have separate jobs. The `anthropic-user-profile-id` header names the customer's user profile, the record in your organization that stands for them. Every request that your operator service account (your app's non-human account) sends for a linked customer carries it.

The payer comes from the request body. To charge the customer, the body's `billing_policy` field must set `bill_to` to `user_profile`. With the header present and no `billing_policy` in the body, you pay for the request.